`effective_limit.amount or "unlimited"` is a Python SDK idiom for showing Claude Enterprise members who have no spend limit. On an effective row from the Spend Limits API, a null `amount` means unlimited, while `"0"` confines the member to their plan's included usage. Because `"0"` is a non-empty string, it prints unchanged. The method sits under the `beta` namespace, and the client reads the Enterprise Admin API key from `ANTHROPIC_API_KEY`.

```python
import anthropic

client = anthropic.Anthropic()

effective_limits = client.beta.organization.spend_limits.effective.list(limit=20)

for effective_limit in effective_limits:
    scope = effective_limit.scope
    if scope.type == "user":
        amount = effective_limit.amount or "unlimited"
        print(f"{scope.user_id}: {effective_limit.period_to_date_spend} of {amount}")
```